**Q: I have the session ID and checkpoint UUID from an agent run and just want to roll the files back from my terminal, no script. I tried `claude -p` with `--rewind-files` and got "File rewinding is not enabled". How do I do it?**

Put an environment variable in front of the command. The Claude Agent SDK sets `CLAUDE_CODE_ENABLE_SDK_FILE_CHECKPOINTING` for you when file checkpointing is enabled in the rewinding session's options, but the bare Claude Code CLI never does, so you have to supply it:

```bash
CLAUDE_CODE_ENABLE_SDK_FILE_CHECKPOINTING=true claude -p --resume <session-id> --rewind-files <checkpoint-uuid>
```

Replace `<session-id>` with the session that created the checkpoint, and `<checkpoint-uuid>` with the UUID of the user message you want to restore to.